**Retired key in Google data controls: I assume I need to leave it working for a while. Correct?**

Correct. The Claude API's beta Data Controls API for Google-managed projects describes an encryption key that a region has retired with a `BetaGoogleManagedProjectRetiredKey` object. The customer is to keep that key usable until its `expires_at`. Retirement by a region therefore does not end your obligation right away; read `expires_at` on the retired key to see how long it must remain usable. This API is the one that manages a Google Cloud project's encryption keys and storage buckets for Claude on Google Cloud's Agent Platform.